# Troubleshooting server tools in Claude for Foundation Models

These entries apply to the beta Swift package Claude for Foundation Models, which runs Claude through Apple's Foundation Models framework on the OS 27 betas. Server tools are web search, web fetch and code execution, which run on Anthropic's infrastructure.

**A response contains blank text segments.** Server tool calls look like this in a `Transcript.Response` entry. Iterate with `for case .response(let entry) in session.transcript` and call `entry.claudeServerToolActivity(for: segment)` on each segment. A non-`nil` result is a `ClaudeServerToolActivity`, which you can match with `case .webSearch(let search) = activity.content`. Any other segment returns `nil`.

**An activity has no `outcome`.** Check whether the model called a client-side tool, one of your on-device `Tool` types, during the same turn. In that case the server result can land in a later response, and `claudeServerToolActivity(for:)` reports the call alone. Read `session.transcript.claudeServerToolActivities` instead, since it is the only place where the call is paired with its result. That property covers all server tool calls across the conversation, and each activity's `content` includes details such as the search `query` and any results received.

**`serverTools` can't be set on the session.** `LanguageModelSession` is Apple's type, so the setting sits on `ClaudeLanguageModel`. To vary tools between conversations, construct one model instance per tool set.

**Searches reach unwanted sites or run too often.** Both `.webSearch` and `.webFetch` accept an optional `domains` filter, which is `.allowing([...])` or `.blocking([...])`. They also accept an optional `maxUses`, as in `.webSearch(maxUses: 5)`.